A logistics company runs its Claude workloads through Amazon Bedrock. A developer there is building a tool that answers questions about carrier rate sheets, and has seen TypeScript sample code that uploads a PDF once with `client.files.upload` and then refers to it by ID. The plan is to copy that pattern into the Bedrock-based service.

The pattern belongs to the Files API on Claude Platform, which stores uploads so that Messages API requests can reference them through `file_id` in content blocks. The Files API is not available on Amazon Bedrock. It is not available on Google Vertex AI either, so moving the tool from one of those clouds to the other would not help.

The developer should settle the platform question before designing the storage layer. A service that has to run on Bedrock or Vertex AI can't be built around `file_id` references.